When a rule seems to be ignored by the hookify plugin, a restart should not be needed, since rules are meant to work immediately. The file's location is the first thing to check: hookify rule files belong in `.claude/` at the project root rather than in the plugin's own directory. The README also advises confirming that the YAML frontmatter contains `enabled: true` and trying the regular expression on its own. Whether the rule has been loaded at all can be seen with `/hookify:list`.